**Why an unexpected file shows up in a Managed Agents plan**

A file buried deep in a repository can appear in the sync plan even though nobody named it. One match is enough: it carries a top-level `type:`, it sits directly inside `agents/`, `environments/`, `memory_stores/`, `vaults/` or `deployments/`, or its filename equals or begins with `agent`, `environment`, `memory_store` or `deployment`. Any folder containing `SKILL.md` is picked up too. This is the directory walk that the Anthropic CLI's `ant apply` performs, with no depth limit, whenever its argument is `.` or a directory.